**Does a reviewed plugin version need a second look?**

Only if its `content_scan` result has changed, because a version's files are fixed once stored. A nightly job on the Claude Enterprise Plugins API can therefore remember which version IDs it has reviewed and download the rest: the served version of every flagged plugin, plus unserved versions that trip the same tests. The archive comes from `GET /v1/organizations/plugins/{plugin_id}/versions/{served_version_id}/content`, with an unserved version's own ID placed in the path instead of `{served_version_id}`.